The Workspaces table on a program's page in the Claude Console lists the status of each workspace for that program. An organization Admin reaches it by selecting the program under Organization settings > Programs. When a workspace is marked with an issue, it does not yet meet one of the program's requirements, and hovering over the issue reveals which requirement is unmet.